An invoice-matching agent for a catering company makes six tool calls in a row before it reports back. Its author, having read that Claude Haiku 4.5 throws away earlier reasoning, plans to copy that reasoning into each tool response so the agent doesn't lose its thread.

That workaround isn't needed. On the Claude API, Claude Haiku 4.5 keeps the thinking blocks of the turn in progress, and a user message carrying a `tool_result` continues that turn. The agent sends its thinking blocks back with every request in the loop, and they stay in context through all six calls, billed as input. With prompt caching, the history is cached, thinking included, by the request that carries the tool results.

Removal comes later. When the bookkeeper types a follow-up, a user message that isn't a tool result, the blocks are stripped and the cache misses from the first one.